Aisha, a computer science student making her first contribution to the Anthropic SDK for Java, was taught to explain everything she writes. Her patch has a note above a line that simply says what the line does, and a six-line explanation above a private method.

Both would come back as Important findings. REVIEW.md, the review instructions in anthropics/anthropic-sdk-java, lists "A comment that restates the code, or that runs past three lines on a symbol that is not public". The first note restates the code, which the rule flags on its own. The second runs past three lines on a private method, and a private method is a symbol that is not public; the three-line limit is stated only for such symbols. Aisha deletes the first comment and cuts the second to three lines or fewer.